The `oss-review` skill in Anthropic's `ip-legal` plugin (claude-for-legal repository) classifies dependencies by license family and maps each license's obligations to the deployment model, meaning how the code will be delivered. It flags packages whose license is unknown and non-OSI packages posing as open source. It then recommends actions drawn from a set of five: comply, replace, remove, seek legal review, or seek commercial license. The result is a memo that a lawyer, or an engineer with attorney access, can act on.